**Making benchmark scores comparable across Claude models**

Comparing two Claude models on an agentic search benchmark such as DeepSearchQA works only if the same judge scores both. When each model grades its own answers, the judge changes along with the candidate and the numbers can no longer be set side by side. The Claude Cookbook's Python harness for the Messages API therefore pins one judge regardless of the model being tested (`claude-sonnet-5-5` in its demo), through a constant called `GRADER_MODEL`:

```python
GRADER_MODEL = "claude-opus-4-6"
```